**Why the cache can be gone after a slow tool finishes**

An agent on the Claude Messages API that uses prompt caching together with async tools can find its cache gone when it sends a slow tool's result. The prompt cache has a lifetime, and a wait that outlasts it loses the cache. The gap comes from the application leaving Claude's `wait` call unanswered while the work runs, which is known as holding the wait call.